A vice president rejects a draft because its opening paragraph reads like a database entry copied from a data terminal. The IB/M&A reference in S&P Global's tear-sheet skill (anthropics/financial-services on GitHub) addresses this directly: "This is a pitchbook paragraph, not a CIQ summary." CIQ refers to S&P Capital IQ, the skill's data source. Claude is told not to paste the company description from the data tools but to rewrite it in 4-6 sentences, in a confident, specific tone. The paragraph characterizes the revenue model (recurring vs. transactional, subscription vs. license), names the customer base at scale ("serves 80% of Fortune 500 banks"), identifies competitive moats by name ("proprietary dataset of X") and frames growth vectors that matter to a buyer or seller. A banker reading it should immediately grasp the company's strategic positioning.